An eval, in the Claude Cookbook's "Cost Optimization on the Claude API" (August 9, 2026), is the fixed set of test tasks that every cost-cutting configuration is scored against. Its job is to catch setups that are cheap but slightly wrong, which the guide does not count as optimizations when they miss the quality bar. In the saved run, a design with Haiku subagents and a Sonnet decider cost roughly 90% less than the Opus baseline, but it scored 9/10 on the ten-claim eval and so did not qualify.